**Tool descriptions and tool selection in the Claude API**

A tool description is the text that explains a tool to Claude when a developer defines tools for tool use on the Claude API. Ambiguous descriptions are the likely cause when Claude calls tool A although the developer wanted tool B. The fix is to sharpen them. Each description should set its tool apart from the others by saying WHEN to use it, not only WHAT it does, so that similar tools can be distinguished by the situation each one fits.